An analytics team connects Claude Desktop to an internal reporting server over MCP, the Model Context Protocol. Their quarterly report takes about five minutes to build, and the call is cut off after three. The analysts have started splitting the report into pieces to get under the limit.

If the company runs a third-party (3P) deployment of Claude Desktop, the administrator can change that limit. Version 1.37937.0, released on 2026-08-25, added the `mcpToolTimeoutSec` setting for 3P deployments. It sets how long an MCP tool call may run before it times out, and it defaults to 180 seconds, which matches the three minutes the analysts see. The administrator sets `mcpToolTimeoutSec` to a number of seconds longer than the slowest report needs. An administrator who wants stuck calls to give up sooner can pick a lower number.